**Q: Checking before I join the waitlist: Claude Duet comes with my Pro plan and draws on the same usage limits, correct?**

Correct, for the duration of the research preview. Anthropic's changelog entry of October 21, 2026 says that during the preview, Claude Duet is included in the Pro, Max, and Ultra plans and shares their usage limits. For a Pro subscriber, that means using Claude Duet, the app in which Claude acts as a proactive agent, counts against the Pro plan's usage limits. The same arrangement applies to Max and Ultra subscribers with their own plans' limits. Anthropic stated these terms specifically for the research preview period.